# Design note: Claude Tag in channels shared across Enterprise Grid workspaces

Claude Tag, Claude working in Slack channels, is normally configured in layers called scopes: the Slack page at the organization-wide root, each paired workspace beneath it, and channels under those. A channel shared across several Slack Enterprise Grid workspaces is handled differently.

**Whether it answers** depends on pairing:

- Every workspace sharing the channel is paired to your Claude organization: Claude Tag answers.
- The workspaces are paired to different Claude organizations: it does not answer.
- One workspace is paired to no Claude organization: it can answer, provided the app is installed for the entire Slack organization.

**What it uses** is the Slack page's settings alone. Bundles, instructions and memory belonging to a workspace or to the channel never reach a Grid-shared channel, and no per-channel override exists. Because access bundles are the only setting that controls credentials, a bundle bound to one workspace gives Claude Tag nothing in such a channel.

Compare a Slack Connect channel, which is shared with another company. There Claude Tag answers only if How should Claude work in channels with guests is Channel only or Full access, and under both it lacks memory, skills, repositories and workspace search. It inherits nothing from the workspace or organization, other than a bundle attached specifically for Slack Connect channels.

| Shared channel type | Shared with | Settings that apply |
|---|---|---|
| Grid-shared | Other workspaces in the Grid | Only the Slack page's |
| Slack Connect | Another company | The channel's instructions and limited access; nothing inherited except a Slack Connect bundle |